**How to prepare for an update to Claude Code 2.1.340**

Several changes in Claude Code 2.1.340 can affect an existing setup. Check the following items, and do the first one before updating.

1. **Review `managed-settings.json` on self-hosted runners.** This change is marked as breaking. Sessions on a self-hosted runner now use the cloud provider and sign-in command in that file, on your cloud bill. Delete any there that you don't want before you update. Also note that the orchestrator deletes the files it wrote to `--debug-dir` when it exits.

2. **Add an allow rule for moves.** Accept edits mode asks before every `mv`. Headless, background and scheduled runs in that mode need an allow rule such as this one:

   ```
   Bash(mv *)
   ```

3. **Search Windows instructions for doubled backslashes.** On Windows, Bash commands treat backslashes differently in this release, to match Git Bash. Look through skills and instructions for commands with two backslashes in a row. Windows sessions also use about a quarter less memory each.

4. **Measure frontmatter.** Frontmatter is the block at the top of a skill, command or agent file. When it is over 64 KB in a file from a project or plugin, that skill, command or agent does not load. Run `/status` to see which file is affected.

5. **Read the gateway's startup warnings.** The gateway warns at startup about four settings, `chatTabEnabled` among them, that Claude Desktop stops accepting on December 17, 2026.